On a planning whiteboard, a developer of a crossword hint app draws a single box labeled "gone at day 28" for the encrypted files that Anthropic writes to the company's Google Cloud Storage bucket. The drawing needs a second box.

Those files are Sealed Safety Data from Enterprise Frontier Safeguards (EFS, in beta), meaning prompts, responses, and model reasoning encrypted in Anthropic's format. In a Google Cloud Storage bucket, an object leaves in two separate steps. First, the bucket's lifecycle rules delete it after it's 28 days old. Second, the rules permanently remove it at least a day later. The corrected whiteboard shows "deleted after 28 days old" followed by "permanently removed," with a gap of one day or more between the boxes. One day is the minimum gap, so the second box shouldn't carry an exact date.